Priya runs marketing for a small tea shop and handles everything in Mailchimp herself: the contact list, the weekly emails, the store promotions and the monthly numbers. She would like help from Claude across all of that work and wonders whether one add-on covers it.

The Claude marketplace lists a plugin called Mailchimp Skills – Automations.app, which bundles 12 Mailchimp skills. According to its listing, they cover audience and consent, segmentation, email campaigns, automation flows, ecommerce, experiments, reporting, deliverability and read-only Marketing API planning. That range spans list upkeep, campaign writing and results, which matches Priya's week. The Marketing API planning is described as read-only.

To get it, she opens the plugin's page at claude.com/marketplace/plugins/mailchimp-skills-automations-app and uses the "Add to Claude" button, which opens in a new tab.